`/analyze-swap-curve` belongs to the LSEG Financial Analytics Plugin, a partner-built plugin in Anthropic's anthropics/financial-services repository. The command analyzes the swap curve, adds government and inflation overlays, and does so with curve trade ideas as the goal. The plugin's `swap-curve-strategy` skill supplies domain knowledge in three areas: swap curve construction, curve trades and real rate analysis.